Adding and replacing are different repairs, and the history of the certificate authority (CA) decides which one a Claude Enterprise MCP tunnel needs. If you supplied your own CA and nobody ever added it to the tunnel, an Owner has to add it. If the CA has been revoked or has reached its expiry, the tunnel's CA gets replaced. In both situations the CA isn't active on the tunnel, one cause of `tls handshake failed` repeating per request in the proxy log.